A travel agency's engineer tries to renew the server certificate of a Claude Enterprise MCP tunnel that serves its fare lookup tool. The certificate is issued by the setup component. The renewal doesn't go through, and the log shows `run init first`.

That message, like `setup did not finish the change to a new CA`, means the renewal is asking for setup to run. The right way to run it depends on who created the certificate authority (CA):

- If the setup component created the CA, the engineer runs setup with a new token.
- If the agency created the CA itself, the engineer runs setup again, which needs no token.

Afterward she runs the renewal again. It skips if setup issued a new certificate, so a skip at that point is expected.